Before any privacy-specific question comes up during setup, Claude puts three quick questions to the user. Their answers change the way the privacy-legal plugin operates, and the skill's text says they do not change what the plugin is able to do. This opening group is Part 0, "Who's using this, and what's connected," in the `cold-start-interview` skill of Anthropic's claude-for-legal repository on GitHub.